**Q:** I tried to sign in to the Claude Science desktop app and can't get in. Did Anthropic discontinue it?

**A:** The standalone desktop app has closed, but Claude Science itself continues inside Claude, at claude.ai/science. Access to the standalone Claude Science app ended on December 16, 2026, or on January 8, 2027 for Enterprise. Those end dates apply to everyone, including people who don't yet have Claude Science available in Claude, so waiting for the new version doesn't extend your time in the old app.

Your saved work wasn't deleted, and it wasn't moved for you either. It is still on the computer or server where you used the app, and you can add a copy to Claude at claude.ai/move-claude-science. On Team and Enterprise, your admin may need to allow that first.